Twenty seats and fifty seats are the two minimums to check before buying Claude Enterprise. A company that wants 30 seats clears the lower floor of 20 but falls short of the higher floor of 50. The 20-seat minimum belongs to the plan purchased online at claude.ai/create/enterprise, called self-serve Enterprise. The 50-seat minimum applies when the purchase goes through Anthropic's Sales team, which is the sales-assisted Enterprise plan.